**Q: I'm new to this. My app has to send lots of automated emails and I don't know which service to call. Can I just tell Jentic the job and have it suggest APIs?**

Yes. Finding an API by use case, meaning by the job it needs to do, is one of the uses named on Jentic's listing in the Claude marketplace. The listing's example prompt is close to this situation: "I need to send transactional email at scale. Which APIs fit, and how do they price?" That prompt states the need, asks for matching APIs, and asks about pricing without naming any provider. Jentic searches more than 10,000 APIs from inside Claude and returns the ones that fit.